**Q: Fork or params? My Claude message thread has replies already and I need a new `system` prompt.**

With the SDK helper for message threads (beta, header `message-threads-2026-08-12`), you can't change `system`, `tools`, or a fixed field on a thread that has a response. Two routes work: create a new helper from `thread.params` with the new value, or call `thread.fork()` and update the copy before it sends its first turn.

The choice depends on thinking blocks. A fork carries them along. If your model has preserved thinking and you're changing `system` or `tools`, take the params route and leave the thinking blocks out of the messages. When that condition doesn't apply, either route is fine.